A data engineer, Kwame, runs a script on a small machine. It fetches a very long Claude conversation, and every message arrives at once, more than he wants to hold in memory. He had assumed the results would come in small batches by default.

His script calls Get chat messages in the Claude Compliance API, `GET /v1/compliance/apps/chats/{claude_chat_id}/messages`. When the `limit` query parameter is omitted, this endpoint returns the full result set in one response. Setting `limit` caps the number of results, and it accepts values from 1 to 1000.

```
GET /v1/compliance/apps/chats/claude_chat_abc123/messages?limit=200
```

Kwame then fetches the remaining messages by passing each response's `last_id` as `after_id`. A value such as 5000 is outside the accepted range; to get everything in a single response, he leaves `limit` out.